To control an agent's permitted actions and keep an auditable record of its actual ones in production, a team can build its Claude agents on the Claude Agent SDK, put guardrails on each tool call, and route traces and audit events to Google Cloud Observability. Anthropic and Google Cloud cover this approach in their technical session titled "Claude on Google Cloud: Monitoring and Securing Agents at Scale."